Anthropic's SWE-bench Pro subset is the coding benchmark behind many of the cost and score comparisons that Anthropic publishes for Claude models on Claude Platform. It holds 482 problems, chosen because they are compatible with Anthropic's evaluation harness. Scores on this subset cannot be compared with the public SWE-bench Pro leaderboard. They also cannot be compared with the SWE-bench Pro results in the Claude Opus 5.5 system card, since those came from runs at `max` effort on a different problem set.